**`stop_reason` on both advisor result variants**

`stop_reason: "max_tokens"` appears in the content of an `advisor_tool_result` block when the advisor model hits its cap. In the advisor tool (`advisor_20260301`, Claude Messages API beta), both variants carry it, `advisor_result` and `advisor_redacted_result`, whichever advisor model is used:

```json
{
  "type": "advisor_tool_result",
  "tool_use_id": "srvtoolu_abc123",
  "content": {
    "type": "advisor_redacted_result",
    "encrypted_content": "EqQBCkYIBRgCIiQ3YTAwMjY1Mi1mZjM5LTQ1NGUtODgxNC1kNjNjNTk1ZWI3Y...",
    "stop_reason": "max_tokens"
  }
}
```

It flags truncated advice, so you can raise the cap or let the executor model proceed on partial guidance. The signal requires `max_tokens` on the tool definition.